`mcp_probe.http_response` contains the HTTP error response that an MCP server sent during the failing step of a credential check. It appears in responses from the Claude API's beta `mcp_oauth_validate` endpoint, which live-probes a vault's MCP OAuth credential, inside the `mcp_probe` object that describes the failed step. The field is `null` if the MCP server didn't return an error response for that step, for example after a timeout or a DNS or TLS failure.